A cloud architect at a hardware wholesaler copies a model name from a colleague's setup on Amazon's cloud and notices it looks nothing like the ones in his own account. The deployment guide in Anthropic's commerce-agents repository explains why: AWS Bedrock has two endpoints with different id formats. Mantle speaks the Messages API and takes dateless ids prefixed with `anthropic.`, drawn from its own lineup, in the form `anthropic.<SERVED_MODEL>`. The Invoke API takes inference-profile ids, shown as `<INFERENCE_PROFILE_ID>`, from your account's catalog. Those are region-prefixed, and older ones are dated and end in `-v1:0`. He first establishes which endpoint his deployment uses, then fills the model fields in the config with ids in that endpoint's format.